**Sending immediately without cancelling the turn in Claude Code**

When tools are still running in Claude Code and you want to send right away, the turn does not have to be cancelled: the running tools are shifted to the background. This has been the behavior since version 2.1.281, released September 23, 2026, replacing the earlier cancellation. The action is called "send now", and either ctrl+enter or ctrl+x ctrl+s invokes it.